**Q: I assumed the Claude Tag channel endpoint takes Slack's channel ID, the one like `C0456EFGH`. Is that what I put in the URL?**

No. The path of the Claude API's beta Get Slack Channel endpoint, `GET /v1/organizations/claude_tag/slack_channels/{id}`, takes the channel identifier that starts with `slch_`. A value like `C0456EFGH` appears elsewhere: the example response puts it inside a `slack` object, apart from the top-level `id` field.

```json
"slack": {
  "channel_id": "C0456EFGH",
  "workspace_id": "T0123ABCD"
}
```

One response therefore carries the top-level `id` as well as `slack.channel_id` and `slack.workspace_id`. If you store these, keep them in separate fields, and build request URLs from the `slch_` identifier.